Safety concerns, futility, external data, a regulatory decision and a sponsor decision are the grounds for stopping a trial early that Anthropic's clinical-trial-protocol skill (anthropics/healthcare) gives Claude to address. Absent early termination, the global end comes with the last participant's last visit, database lock or a set date, while each individual finishes after the final visit or procedure in the Schedule of Activities (SoA), final follow-up included. The skill gathers these points in subsection 4.4, End of Study Definition.